**Why does it matter which hosts I allow for the Agent Proxy's own cloud identity?**

*I run the self-hosted Agent Proxy and gave it an AWS identity. I assumed sessions never touch credentials, so any AWS host should be safe to allow. Right?*

No. In the self-hosted Agent Proxy's secrets file, an entry with `identity: aws_credentials` or `identity: gcp_access_token` makes a session's calls run as the proxy's own cloud identity. If the entry's `allowed_hosts` (the hosts the entry may be used for) includes the wrong service, a session could read the proxy's cloud secrets, or obtain cloud credentials that work outside the proxy.

That is why secret and key stores, identity services such as STS and IAM, AWS CloudFormation, services that run commands as the caller, and shared hosts have to stay out of that entry's `allowed_hosts`.